**Q: After an MCP server returns `InputRequiredResult`, do I resend with the same JSON-RPC id and only my answers?**

No on both counts. In the Multi Round-Trip Requests sequence of the Model Context Protocol (MCP) specification, revision 2026-07-28, the retry is a new request with a different id, and it carries the original params along with `inputResponses`:

```text
Client -> Server: request (id: 1)
Server -> Client: InputRequiredResult (inputRequests)
Client -> Server: request (id: 2, original params + inputResponses)
Server -> Client: response
```

An `InputRequiredResult` is the server's way of saying it needs client input (sampling, elicitation, or roots) to complete the request. Its `inputRequests` state what the server needs, and your `inputResponses` supply the matching answers. The server then returns the response to the second request.